**Q: I treat "also post to channel" on a Slack thread reply as something for replies the whole channel must see, never as a default. Is the slack-messaging skill equally strict?**

Yes, its guidance matches your practice. The option is called `reply_broadcast`, and it posts a thread reply to the channel as well. The slack-messaging skill, part of the partner-built Slack plugin in the anthropics/knowledge-work-plugins repository, says to use `reply_broadcast` only when the reply contains information everyone needs to see. That condition fits the skill's general thread etiquette, which is to reply in a thread when responding to a specific message so that the main channel stays clean.